**Q: I assume I'll have to create a separate account or new credentials before Claude can reach my Webex data. Is that right?**

No, not according to the Webex for Claude listing in the Claude marketplace. The listing says that the Webex Suite MCP, the integration that brings Webex meetings, messages and Vidcast videos into Claude, runs through the Webex account you already have. Its wording is: "All of this works securely through your existing Webex account, no new logins, no extra setup required." That statement covers all three areas the integration handles, so by the listing's account the same existing Webex account is used whether you ask Claude about a meeting, a message or a video.